However much or little AI contributed to a build, the person who ships it takes full ownership of the final result. Questions about who is responsible, how the work is tested, and who is accountable for what ships all relate to this ownership. In the 4D Framework for AI Fluency, taught in Claude Academy's AI Fluency for Builders course, the competency that covers them is Diligence.